**I already have a deployment that I created outside Terraform. Can I bring it under Terraform management without recreating it?**

Yes. The Anthropic Terraform provider, which is in public beta, supports importing an existing deployment into its `anthropic_beta_deployment` resource. A deployment is a configured instance of a Claude Managed Agents agent, bound to an environment, credentials, initial events and an optional schedule. Run `terraform import` with the resource address and the deployment's ID:

```shell
terraform import anthropic_beta_deployment.example_beta_deployment '<deployment_id>'
```

Here `example_beta_deployment` is only the sample resource name from the provider's reference page, so substitute the name used in your own configuration. Replace `<deployment_id>` with the ID of the deployment that you are importing.